**Q: Do I have to upload my files to Claude Cowork first?**

You don't. Local file access is one of the key capabilities that Anthropic lists for Claude Cowork, and it means that Cowork reads from and writes to files on your machine directly. The product guide spells out the three steps that this removes: "No uploading, no downloading, no copying things into a chat window." The access runs in both directions. Cowork can read a document that is already on your computer, and it can also write files to your machine.